Priya runs engineering at a small startup and is choosing which conference recording her team should watch over lunch. She wants to hear from a technical leader whose company depends on Claude for a product used by the general public, and she cares more about reliability than about demos.

One match is the Code with Claude session titled "How Lovable vibecodes production software at scale". The speaker was Fabian Hedin, Cofounder and CTO of Lovable. In the session, Hedin walked through the systems that Lovable built to run Claude reliably at consumer scale. That focus fits Priya's question because Lovable is a platform that non-developers use to ship production software. A recording is offered on the session's page on claude.com, under the "Watch recording" link, so her team can see Hedin's walkthrough directly.